**`type` and `triple_click` in the Claude Messages API computer toolset**

`type` and `triple_click` are two actions of the computer toolset in the Claude Messages API. The `type` action takes `ComputerTypeInput` and types the string in its `text` field on the keyboard. The `triple_click` action takes `ComputerTripleClickInput` and triple-clicks the left mouse button at a specified (x, y) pixel coordinate. If `coordinate` is omitted, the triple-click happens at the current cursor position. An example input for `type`:

```json
{ "text": "hello world" }
```